Which bash tool version goes with the October 2024 Claude Sonnet 3.5 model and with no other model? On the Claude API, that version can be recognized by its requirements: the `anthropic-beta: computer-use-2024-10-22` header on each request, and access solely through the SDK's beta namespace. Its type string is `bash_20241022`. The model it serves has been retired, and the current version for letting Claude request shell commands, `bash_20250124`, needs no beta header.